For search-ranking reasons, a hiking-trail guide's web server sends every `www.` request on to the bare domain with a 301. The developer registered the `www.` address for agent notifications. Browsers handle it fine, yet the notifications stopped at the very first attempt.

Anthropic never follows redirects from a Claude Managed Agents webhook endpoint (beta, on the Claude API and Claude Platform on AWS). A `3xx` response sets the endpoint to `disabled` immediately, without a retry, and its `disabled_reason` is `auto-disabled: endpoint URL returned a redirect (3xx)`.

To deliver to the bare domain instead, the developer should:

1. Add a new endpoint with the new URL and the same event types.
2. Delete the old endpoint.
3. Update `ANTHROPIC_WEBHOOK_SIGNING_KEY`, because the new endpoint has its own signing secret.

Events emitted while the old endpoint was disabled aren't replayed.